**Confidence bands 75-100 and 50-74**

Confidence 75-100 marks a critical issue and confidence 50-74 marks an important issue in the review output that the Feature Development Plugin's README describes. Beyond those two groups, the listed output includes specific fixes, each located by a file:line reference, and references to project guidelines. Separately, that README states that the reviewer only reports issues at ≥80. The agent in question is `code-reviewer`, which Anthropic's plugin launches in Phase 6 of `/feature-dev`.